**What MCP tunnels let a Managed Agents session reach**

An MCP tunnel controls how Anthropic reaches MCP servers in your network. In Claude Managed Agents (beta), it lets a session in Anthropic's cloud sandboxes use a private MCP server, for example one fronting a database or an internal API behind your firewall. Sessions in self-hosted sandboxes, where tools run on your own infrastructure, can work with tunneled MCP servers or public ones.